`StructuredOutputModel` (namespace `Anthropic\Lib\Contracts`) is the interface a class implements to serve as a structured outputs schema in the Claude PHP SDK. Structured outputs make Claude's response follow a schema. The class also uses `StructuredOutputModelTrait` from `Anthropic\Lib\Concerns`. Its name is then passed to `$client->messages->create()` as the `format` entry of `outputConfig`.

```php
use Anthropic\Lib\Concerns\StructuredOutputModelTrait;
use Anthropic\Lib\Contracts\StructuredOutputModel;

class ContactInfo implements StructuredOutputModel
{
    use StructuredOutputModelTrait;

    public string $name;
    public string $email;
}

$message = $client->messages->create(
    maxTokens: 1024,
    messages: [['role' => 'user', 'content' => 'Extract: John Smith (john@example.com)']],
    model: 'claude-opus-5-6',
    outputConfig: ['format' => ContactInfo::class],
);
```